**Path prefixes** is a setting in the **Edit connection** dialog of an authorization server connection in Claude Tag federated agent access. It limits the connection to paths that start with one of the prefixes you enter. When the connection also lists **Allowed API paths**, a prefix can't allow any path outside that list. The `*` character isn't a wildcard in a prefix and matches only a literal `*`.